**`MessageBatchResult` (Claude API Message Batches)**

`MessageBatchResult` is the type in the Claude API's Message Batches that represents the processing result for a request. It is a union of four types: `MessageBatchSucceededResult`, `MessageBatchErroredResult`, `MessageBatchCanceledResult` and `MessageBatchExpiredResult`. Any given result takes one of these four forms. The result describes a single request, while a Message Batch as a whole is a batch of Message creation requests.

```
MessageBatchResult = MessageBatchSucceededResult or MessageBatchErroredResult or MessageBatchCanceledResult or MessageBatchExpiredResult
```